**Claude API version `2026-10-21`: request content it refuses**

API version `2026-10-21` of the Claude API answers with a 400 error when a request contains any of these:

- a `document` block sitting directly in an `assistant` message
- a `text` block in a `user` message whose `citations` array is non-empty
- `temperature`, `top_p` or `top_k`

The checks run on Messages API calls to `POST /v1/messages`, on token counting, and on every request inside a Message Batch that was created with `2026-10-21`.